**Signed in to Claude in one Office app but prompted in another**

A user who has already signed in through one Office app, or under one Office account, may still see a sign-in prompt after switching to a different one. This happens when the second app or account keeps separate storage. Claude for M365 holds the sign-in in storage on the device, so each Office app or Office account with storage of its own has to be signed in individually.